**Reviewing a teammate's design doc: the browser talks to `api.anthropic.com` directly, with no server in between. Our organization is under zero data retention. Anything to flag?**

Flag the direct browser calls, because they will not work. When an organization has a zero data retention (ZDR) arrangement with Anthropic, the Claude API rejects that organization's cross-origin (CORS) requests, and a call from a web page to `api.anthropic.com` is a cross-origin request. The design needs a back end that your team runs. The browser sends its request to that back end, the back end calls the Claude API, and the result goes back to the page. The web application can still use Claude under ZDR, as long as the API requests originate from your own back end.